**Giving an agent messages or an outcome at session creation**

A Claude Managed Agents session can receive its first input in the same request that creates it. A target for the agent to work toward is sent as a `user.define_outcome` event, and work starts as soon as it is received. A user message is sent as a `user.message` event. No other event types are supported here, no more than 50 events fit, and array order is processing order. The field is `initial_events` in the body of the beta endpoint `POST /v1/sessions`.